A Microsoft 365 administrator at a retailer is explaining Claude's Office add-in to a new hire, who says the scrambled user value in its activity data must be impossible to trace back to anyone. The administrator wants to give the precise picture.

In Claude for M365, usage events sent to Anthropic's server at `pivot.claude.ai` gain three identifiers from Office when the user is signed in to Office: the Entra ID tenant ID, the domain of the user's email address, and the hash that chat history is keyed to.

The new hire's assumption is wrong about that hash. It is unsalted, so anyone who knows the user's Entra ID object ID can match it. These three values depend on the Office sign-in, whereas the account and organization IDs on events depend on a Claude account sign-in.